`get_ncd`, `get_nca` and `get_cal` are examples of the detail retrieval tools in the CMS Coverage connector for Claude, which works with Medicare Part B coverage policies. These tools fetch complete policy documents. A retrieved document includes the coverage criteria, indications, limitations, effective dates and documentation requirements of the policy.